**An ID I saved last week now returns 404. Lost for good, or worth another try?**

*We store resource IDs from the Claude Compliance API and fetch them later in a batch.*

Usually it is gone. When a 404 Not Found message names a resource, that most often means the resource was deleted or never existed. Retrying is normally pointless, so drop the ID from your processing queue and continue with the rest of the batch.

"Usually" matters here, since some Compliance API 404s mean something else. Read the message before you discard the item, and pay closer attention when it does not name the resource that you asked for. If you take the case to support, include the `request-id` response header value.